A report that only lists an organization's Bundles needs a different permission from a job that attaches them to Slack channels. Bundles are Claude Tag's named sets of access, managed through the beta Claude Tag API that only Claude Enterprise organizations can call. Both programs use the Enterprise Admin API key in `ANTHROPIC_API_KEY`, on top of the API's other prerequisites. To make changes, that key needs the scope `write:claude_tag`, and to read, it needs `read:claude_tag`.